**Roughly how much bigger does a prompt get, in tokens, on Haiku 5.5 versus Haiku 4.5? Quirk of this one model?**

Expect about 30 percent more. Send the same input text to Claude Haiku 5.5 and to Claude Haiku 4.5, and the newer model counts approximately 30 percent more tokens. A prompt measured at 10,000 tokens on Claude Haiku 4.5 would land somewhere near 13,000, but that number is only a ballpark, because the real increase depends on what the text contains.

The change isn't peculiar to Claude Haiku 5.5. It comes from the newer tokenizer (the part that divides text into tokens), which Claude Haiku 5.5 shares with Claude 4.7 and later models, and every model on that tokenizer shows the same effect.